Olumide, who builds internal software for a newspaper, reviews a draft test for tools that let a language model search the story archive. Some questions feel artificial, and one realistic question takes so many lookups that he considers cutting it.

Anthropic's MCP Server Evaluation Guide, part of the mcp-builder skill, speaks to both concerns. Questions for an MCP server, which offers tools to an LLM, should mostly reflect real human use cases: the kinds of information retrieval tasks that humans assisted by an LLM would care about. Questions may also require dozens of tool calls. The guide gives two reasons for allowing that length: it challenges LLMs with limited context, and it encourages MCP server tools to reduce the information they return. Olumide keeps the long question and rewrites most of the artificial ones around things a reporter would look up.